**Q: Coming from CSS, should I write `lineHeight: '22px'` or `1.5` in my Claude Code mod's message style? And where are the allowed ranges?**

Use neither form. In the `style` object that a mod passes to `$.theme.set` for the Desktop app's Code tab, sizes are numbers of points:

```javascript
const style = {
  Text: { fontSize: 15, lineHeight: 22 },
}
```

`ThemeStyle`, in the types for your build of Claude Code, defines the format and range of every value, so look there for a property's limits. If you catch the error from a rejected call, it can name the property to change, as in `style.Text.fontSize is a number of points, 11 to 28`. Message styles require Claude Code v2.1.329 or later in the Code tab.